**Slack posting limits in the daily-brief quickstart**

Slack posting in daily-brief, a Claude Managed Agents quickstart in anthropics/claude-quickstarts, is limited by channel membership, not by scope. The bot token can post to any channel the bot is in, and the bot has to be in the source channels in order to read them. The agent's run steps say to post only the brief and only to the destination channel, but that is a prompt rule. The README therefore advises keeping the bot out of channels it does not need.